A data analyst at a furniture retailer asks the Slack administrator, Kwame, to let Claude read sales exports from Amazon S3. Kwame also hopes to list an internal reporting site, `reports.example.com`, on the same connection, since his team hosts it on AWS.

Kwame is setting up an AWS role connection in Claude Tag's federated agent access, which lets Claude use an IAM role while working in Slack channels. Its **Allowed AWS hosts** field accepts only hosts that end in `.amazonaws.com`. For the exports, he can name a single host or use a wildcard:

```
s3.us-east-1.amazonaws.com
*.amazonaws.com
```

The reporting site's address doesn't end in `.amazonaws.com`, so it can't go in this field. Kwame enters `s3.us-east-1.amazonaws.com`, the host the analyst's task needs.